Deciding between pre-built and custom skills depends on whose knowledge is involved: general expertise that is already trained in suits pre-built skills, and knowledge that belongs to your own organization calls for building your own. This principle emerged at Box as it added document creation to the Box Agent with Anthropic's Skills API. Box's Darryl Sladden, who said the company is betting on the trajectory of AI, put it to others as follows: "Our advice is to look at each capability not only how it is now, but how it will be in six months."